A freelance court interpreter is working out what he owes for the rest of the year when he notices that one of his spring tax payments never went out. He wants to know what Claude will do with that gap.

Anthropic's small-business plugin includes a skill called tax-season-organizer, which calculates quarterly estimated taxes. For a quarter whose due date has passed unpaid, it has Claude work in three parts:

1. Name what was missed, with the amount and date.
2. Show the catch-up amount separately from the going-forward amount.
3. Send the penalty question to the accountant.

The missed quarter gets this separate treatment because a late payment accrues interest and penalty from its own due date. The penalty goes to the accountant because it depends on prior-year figures that the skill does not have.